The Claude API and Claude Platform on AWS are the two platforms that offer prebuilt self-hosted workers for Claude Managed Agents. These workers claim agent sessions from a queue and run them in a sandbox that you host. Their status is beta on each platform, so neither one offers them as part of the standard API. The required beta header is `managed-agents-2026-04-01`.